An events company's nightly job creates Zoom meetings in bulk and crashes whenever Zoom answers that it has been asked too often. Lena, who maintains it, wants it to pause and try again, yet still fail on real mistakes.

The meeting lifecycle example in the Zoom plugin (Anthropic's knowledge-work-plugins repository) handles the per-user limit of 100 create/update operations per day by wrapping its `createMeeting` helper:

```javascript
async function createMeetingWithRetry(accessToken, meetingData, maxRetries = 3) {
  for (let attempt = 1; attempt <= maxRetries; attempt++) {
    try {
      return await createMeeting(accessToken, meetingData);
    } catch (error) {
      if (error.message.includes('Too many requests')) {
        console.log(`Hit per-user limit. Attempt ${attempt}/${maxRetries}`);
        if (attempt < maxRetries) {
          await sleep(5000);  // Wait 5 seconds
          continue;
        }
      }
      throw error;
    }
  }
}
```

A message containing `Too many requests` triggers a 5-second wait and another attempt, up to three by default. When the last attempt fails, the error is rethrown. Every other error is rethrown immediately.